Three responses are open to a developer whose Claude Managed Agents (beta) session reports that a Model Context Protocol (MCP) server failed to connect or authenticate. The application can let the session carry on without that server's tools, rotate the credential, or stop further interaction. The platform tries the connection again when the session next moves from idle to running, that is, from `session.status_idle` to `session.status_running`.